Copying a snippet from an old tutorial, the maker of a crossword hint app hoped one extra line would put her requests at the front of the queue:

```python
import anthropic

client = anthropic.Anthropic()

message = client.messages.create(
    model="claude-sonnet-4-6",
    max_tokens=1024,
    messages=[{"role": "user", "content": "Hint for: 'Capital of Peru', 4 letters"}],
    service_tier="auto",
)
print(message.usage.service_tier)
```

The printed value is never `"priority"`. Her Python SDK code is correct, and the Messages API does support service tiers on Claude Sonnet 4.6. What she lacks is a Priority Tier commitment, an organization's contracted amount of prioritized capacity. A request is served at Priority Tier only when the organization already holds one; `"auto"`, the default, uses that capacity if available and otherwise falls back to other capacity. She cannot buy her way in, because service tiers are legacy and Anthropic no longer sells these commitments. For guaranteed capacity, the route is to contact Anthropic sales.